Getting Claude for M365 users onto a newly registered, organization-owned Entra application for Amazon Bedrock takes changes in AWS, Entra, and the manifests. AWS must trust the new application ID, so it joins Anthropic's ID in both the trust policy and the OIDC provider's client ID list. Entra must restrict tokens, so everyone who should hold the role is assigned and "Assignment required?" is switched to Yes. Each Bedrock manifest, including the one for Outlook, is then regenerated, given a higher `<Version>` number, and redeployed. The setup wizard does the regeneration when run with your application ID in `graph_client_id`.